An open-source maintainer named Zainab set up her repository for other coding agents, with project instructions in `AGENTS.md`. A contributor who uses Claude Code asks whether the project now needs a duplicate file for Claude.

It generally doesn't. Claude Code can read `AGENTS.md` as project instructions, so the repository works with no added `CLAUDE.md`, no import and no setting. By default this applies when the working directory and the directories above it contain no `CLAUDE.md` or `CLAUDE.local.md`.

Two limits matter for the contributor. Reading `AGENTS.md` directly needs Claude Code v2.1.277 or later. Also, Claude can't read `AGENTS.md` in some sessions, and for those the fix is to import `AGENTS.md` from a `CLAUDE.md`, which brings its content in through the import.